After piloting Claude Desktop on one Mac, Kenji would rather not write a configuration profile by hand for the agency's Claude for Government rollout. He wants a file based on the setup that already works.

The **Export** menu in Claude Desktop's configuration window (under the **Developer** menu, **Configure Third-Party Inference**) produces a `.mobileconfig` to start from. Before exporting, he confirms that **Trust bootstrap-delivered settings** in the **Source** section is off, so the file does not carry it.

Two checks come before he uploads the file to his management system. First, it must set `bootstrapUrl`, `disableDeploymentModeChooser` (`true`), and `deploymentMode` (`3p`), each as a string. Second, if `PayloadScope` says `User`, he changes it to `System`, because the profile should be installed for the whole computer and not for one user account.